Halfway through generating quiz questions for a school science app, the agent starts writing at university level. The developer watching it wants to halt it right away and then give a correction that spans several lines.

She is attached to the Claude Managed Agents session through the terminal view of `ant beta:sessions connect` (`ant` CLI 1.32.0 or later), where two keys do the job. Esc interrupts the agent while it's running by sending a `user.interrupt` event. Enter sends whatever is on the input line as a `user.message` event.

Because Enter sends immediately, it can't be used for line breaks. Alt+Enter or Ctrl+J starts a new line instead. So she presses Esc, types the target age group, presses Ctrl+J, adds a sample question on the next line, and presses Enter to send the whole correction as one message.